**Any way to confirm `ant` will hit Amazon Bedrock before I send a message to Claude?**

Run `ant auth status` with the same Bedrock region setting that you plan to use for the real request. If you configure the region by environment variable, that looks like this:

```bash
ANTHROPIC_BEDROCK_REGION=us-west-2 ant auth status
```

Find the `Bedrock` row in the output and confirm that it's marked `(active)`. If it isn't, check for a setting that takes precedence over the region: `ANTHROPIC_API_KEY`, `ANTHROPIC_AUTH_TOKEN`, an `ant` profile from `--profile` or `ANTHROPIC_PROFILE`, Workload Identity Federation variables, or settings for another cloud platform. Routing to Bedrock's `bedrock-runtime` endpoint by region is a feature of the latest version of the `ant` CLI.